# The Health Audit in the entity-compliance Skill

The corporate-legal plugin in Anthropic's claude-for-legal GitHub repository includes a skill called entity-compliance, which keeps a YAML tracker of each corporate entity's filing deadlines. Its Mode 4 is the health audit:

```
/corporate-legal:entity-compliance --audit
```

The audit looks beyond filing status and covers five areas.

**Filing compliance.** It surfaces overdue items and items of unknown status, and it suggests running `--sweep` to confirm the unknown ones.

**Entity health.** Entities marked `dormant` are flagged so that someone can consider dissolving them, since a dormant entity still incurs annual fees and registered agent fees and carries ongoing compliance obligations. A dormant entity whose formation_date is older than 5 years is named a dissolution candidate. An entity with no formation_date is reported as a data gap.

**Good standing gaps.** Where the tracker has no `confirmed_good_standing` date, it is unknown whether the entity is in good standing, which is a risk if a transaction needs a certificate on short notice. A date older than 12 months counts as stale and worth refreshing, especially when M&A or financing is anticipated.

**Foreign qualification gaps.** The audit lists states in the company's operational footprint (offices, employees) where entities are not foreign qualified. This is raised only as a question, because the attorney must confirm operational presence.

**Intercompany agreement gaps.** If the practice profile, the plugin's CLAUDE.md file, marks intercompany agreements as partial or no, the audit flags which entity relationships likely need agreements, such as parent-subsidiary services, IP licenses and loans.

The report closes with a numbered list of recommended actions, with the highest priority first.